# How the self-hosted Agent Proxy reports a failed start

The command `claude self-hosted-agent-proxy run` starts the Claude Code self-hosted Agent Proxy, downloading it first when necessary. A failed start ends with one of three exit statuses.

| Status | Meaning | Examples |
| :- | :- | :- |
| 2 | A configuration problem | A missing or invalid setting, or a log file or hooks folder that the proxy can't use |
| 78 | A refusal that no restart fixes | A missing Agent Proxy key, a mistyped `run` command |
| 1 | Any other failure | A failed download, a CA file that the proxy can't load |

A status 2 message points to the variable at fault and leaves its value out, as in `invalid setting: SELF_HOSTED_AGENT_PROXY_CA_FILE: required`.

Whether a bad key produces an exit status depends on the download. If `run` has to fetch the proxy, an expired or mistyped key ends the command with 78, and so does a version that is no longer supported. If the proxy is already on the machine, a refused key appears instead on the health listener, where `/readyz` answers 503.

The download leaves its own traces. Claude Code prints the license and beta notices when it fetches the proxy, and a proxy that runs as a service sends them to the log. From the first download on, the folder `claude-agent-proxy/versions/<version>/` holds the proxy together with `LICENSE.txt` and `THIRD_PARTY_NOTICES.txt`. That folder is located under `$XDG_DATA_HOME` of the proxy's account, `~/.local/share` by default.